**Q: How do I connect our GitHub repo as a plugin marketplace for our Claude org? I tried, and the repo wasn't showing up.**

On a Claude Team or Enterprise plan, first confirm that Cowork and Skills are both enabled. Go to Organization settings > Plugins & skills, open the "Marketplaces" tab, click "Add plugins," and select "Sync from GitHub." Enter the repository in owner/repo format, for example `acme-corp/claude-plugins`. On github.com it must be private or internal.

Two credentials are involved. Your personal GitHub token is verified to confirm that you have access, and Cowork then uses its GitHub App installation token for sync operations. If you can't see the repo, make sure the Claude GitHub App is installed in that repository.